Two odd incidents turned up in the logs of a school's room-scheduling agent, written in Java with `toolRunner.streaming()`, the streaming mode of the Anthropic Java SDK's tool runner. In one, Claude began a booking call and the booking tool never ran. In the other, the tool ran without usable arguments.

The streaming runner handles two kinds of broken tool call differently:

- A call that `max_tokens` cut off is skipped, which fits the first incident.
- A call with invalid JSON is run, which fits the second.

Because the runner executes the tools itself and lets the second kind through, validation has to live inside the tool. The booking tool should confirm that a room and a time are present before it writes anything to the schedule.